**Which Claude Code release brought in Opus 5, and what did it do to fast mode?**

Claude Code 2.1.219 added Claude Opus 5, model ID `claude-opus-5`, and made it the default Opus model at that point. It came with a 1M context window, and fast mode on it was priced at $10/$50 per Mtok (million tokens).

Fast mode's lineup changed in the same release. Opus 4.7 was removed, so from 2.1.219 the `/fast` command applied to Opus 5 and Opus 4.8. Anthropic also updated the claude-api skill in that version so that it defaulted to Claude Opus 5 and offered a migration path from Opus 4.8.